**Starting Claude Code on Linux machines with an autofs `/home`**

On a Linux machine where `/home` is an autofs map, Claude Code stopped looking up files directly in `/home` as of version 2.1.323 (November 12, 2026), which improved start-up. `/home` sits one folder below `/`. A machine whose map root is nested further down than that should have `CLAUDE_CODE_AUTOMOUNT_ROOTS` set.